Loyalty points doubled for two hundred customers of a coffee roaster. The agent had been running a script that adds a bonus to each account, late in a turn that had already lasted nearly an hour.

The roaster uses self-hosted Claude Managed Agents on Docker Compose. There, as on Kubernetes, a sandbox stops after about 1 hour and the turn continues in a new sandbox. The tool call that was cut off runs again from the start, so accounts credited before the stop were credited again. The exception is a call that your client approved: it returns an error instead of rerunning.

Two habits protect long turns. Avoid commands that cause harm if they run twice, for example by setting each balance to a computed total instead of adding to it. And have the agent upload or push its work as it goes.